Calling `create` on `client.beta.organization.claude_tag.bundles.credentials` in Python adds a credential to a Claude Tag Bundle and returns it. The Bundle ID comes first, as a positional argument. This example, using the beta Claude Tag API for Claude Enterprise organizations, adds an `oauth2_jwt_bearer` credential and prints its ID from `credential.id`:

```python
from pathlib import Path
import anthropic

client = anthropic.Anthropic()

credential = client.beta.organization.claude_tag.bundles.credentials.create(
    "capp_011CZkZjLP1cWxj5EtMmdgbq",
    display_name="Customer records",
    allowed_hosts=["crm.example.com"],
    auth={
        "type": "oauth2_jwt_bearer",
        "private_key": Path("private-key.pem").read_text(),
        "token_endpoint": "https://login.example.com/oauth2/token",
        "issuer": "crm-client",
        "audience": "https://login.example.com",
    },
)

print(credential.id)
```